**The number Claude won't keep**

Freelance translator Marta is tired of looking up her bank account number whenever Claude drafts an invoice. She types the number and adds "remember this." Claude replies that it can't save it.

This is a fixed limit of Claude's memory, the feature that carries context from one chat to the next. Some information is never saved to memory, even on request, including:

- government ID numbers
- criminal history
- financial account numbers
- immigration status

Claude tells the user when it can't save something for this reason, which is the message Marta received. The limit differs from the opt-in for sensitive topics such as health or politics, since asking doesn't lift it. Marta needs to keep the account number in her own invoice template, while memory can still hold everyday context such as her role, her ongoing projects and her communication preferences.